Per-project activity for a single day is available from two places in the Claude API's organization analytics, both paged with a cursor. One path is `GET /v1/organizations/analytics/projects`, which is named Get Project Usage. The other is `GET /v1/organizations/analytics/apps/chat/projects`, which the beta reference lists as Get Chat Project Usage.